How you access Claude determines how you set up the Claude Code GitHub Action, which runs Claude Code in a repository's workflows. If your access is through Microsoft Foundry, Amazon Bedrock, or Google Cloud's Agent Platform, follow the setup for using Claude Code GitHub Actions with cloud providers. If you use a Claude subscription or the Claude API, quick setup is available to you through the `/install-github-app` command in Claude Code.